**Preventing a person's mod from blocking an organization's plugin**

In Claude Code, a mod a person installed has no power to refuse or narrow a plugin marked `requiredByOrganization`, or one whose id managed settings enable in `enabledPlugins` or name in `prependPlugins` or `appendPlugins`. The organization's prepended and appended mods keep judging it, and any refusal covers the entire plugin. Copying an organization's id gains little: the namesake avoids only the person's own judges, and its module stays out under `allowManagedModsOnly`. Anything in the `prepend`, `append` or `builtin` tiers is always let through. These are the `plugin.register` rules of the sec-default mod.